# Incident write-up: a stale prompt and a crash in a Managed Agents client

This fictional incident involves a TypeScript client for Claude Managed Agents (beta) whose session used subagents, each working in its own thread.

**Symptoms.** An approval prompt for a subagent's tool call stayed on screen after the thread had ended. Later the idle event stream timed out and the process crashed. After a manual restart, the client exited although the session was waiting for an answer.

**Cause 1: calls closed only on result events.** The client recognized `user.custom_tool_result` (by `custom_tool_use_id`), `agent.tool_result` (by `tool_use_id`) and `agent.mcp_tool_result` (by `mcp_tool_use_id`). When the server closes a subagent's call, the stream may show only the thread's status. Anthropic's reference custom tool loop handles this:

```typescript
case "session.thread_status_idle":
  if (event.stop_reason.type !== "requires_action") dropThread(event.session_thread_id);
  break;
case "session.thread_status_terminated":
  dropThread(event.session_thread_id);
  break;
```

`dropThread` deletes calls with that `session_thread_id`. All calls are cleared on `session.status_terminated` or `session.deleted`.

**Cause 2: only SDK errors triggered a reconnect.** Some runtimes raise their own error on a stream timeout. The reference loop reconnects after any failure while reading an open stream. It is stricter while connecting, retrying only an `Anthropic.APIError` with status 408, 409, 429, 5xx or none. Both paths call `stream?.controller.abort()` and sleep 1000 ms.

**Cause 3: every idle status counted as finished.** A `session.status_idle` whose `stop_reason.type` is `"requires_action"` leaves the turn open. The reference loop sets its `done` flag only for other stop reasons, clears pending calls at that moment, and resets `done` to false on `session.status_running`, `user.message` or `user.define_outcome`.

**Resolution.** The team replaced its event handling with the reference loop.